Using native scripts is a best practice for multilingual content on Claude Platform. Text should be sent to Claude in the writing system that the language normally uses, not as a transliteration, which respells the words in another script. Hindi, for example, would be submitted in Devanagari instead of Latin letters. Following this practice gives optimal results. Claude handles input and output in most world languages that use standard Unicode characters.